**Q: I run communications for a small nonprofit, and I assumed the Email Design & Copy - Automations.app plugin was only for online stores. Is that so?**

No. The Claude marketplace listing for Email Design & Copy - Automations.app says that the plugin is "Built for creators, agencies, nonprofits, and teams in any industry," so nonprofits are named directly and no single industry is singled out. The email types it mentions also go beyond retail: the listing says the plugin designs newsletters, launches, promotions, welcome emails and more. A nonprofit's regular newsletter or a welcome message for new subscribers falls within those stated uses, just as a product promotion does for a shop.